**Q: I'm new to this plugin. When bad parts turn up, where does Claude look to work out where they all are?**

The ncr-writeup skill in Anthropic's Claude for Manufacturing plugin, which writes the nonconformance report (NCR), tells Claude to read the consolidated workbook first. On-hand quantity comes from the workbook's `inventory` tab, which holds one row per part per location. Parts still at the machine come from `production_output`. Each location is then mapped into the five containment types using the plant's vocabulary from the `## Plant context` block. In-transit and at-customer quantities are not on `inventory`. For those, Claude is told to read shipment records, using the ERP (Oracle NetSuite or Infor M3) when it is connected.